# Glossary: federation terms in the Anthropic Terraform provider

These terms describe how automation authenticates to the Claude API through Workload Identity Federation.

**Service account** (`anthropic_service_account`). An identity with no permissions of its own. Its abilities come from the workspaces it belongs to and from the federation rules that name it as their target.

**Organization role.** The optional `organization_role` argument on a service account sets the account's role in the organization. Left unset, it is `developer`.

**Federation issuer** (`anthropic_federation_issuer`). For GitHub Actions, this is GitHub's OIDC issuer, declared with a `name` and `issuer_url = "https://token.actions.githubusercontent.com"`. Its signing keys come from OIDC discovery. An organization that already has a GitHub Actions issuer imports it into Terraform under its existing `name` rather than adding another. When that issuer backs a rule with the `org:admin` scope, later edits to it belong in the Claude Console.

**Federation rule** (`anthropic_federation_rule`). The link between an issuer, given as `issuer_id`, and a service account, given in `target = { service_account = { service_account_id = ... } }`. It also carries an `oauth_scope` and a `workspace_id`. A workflow authenticates with the rule, and a Terraform output can publish the rule's `id`.

**Access token.** What a matching workflow run receives in exchange for its OIDC token. It is short-lived and acts as the service account in the workspace. Two limits apply together: the token may do only what both the rule's `oauth_scope` and the account's `organization_role` permit.

**Federation profile.** A file at `configs/<name>.json` in the configuration directory, chosen by setting `ANTHROPIC_PROFILE` to `<name>`. It lists the rule, the service account, the organization, and the file that holds the workload's identity token. If the rule covers all workspaces or more than one, the profile's `workspace_id` setting picks the workspace.